Before editing any mail settings, check three things about your SMTP server: whether it offers STARTTLS, whether your self-hosted Claude Managed Agents server trusts its certificate, and whether it can be reached directly on port 587 (or on another port that you set). An in-house certificate authority is fine once you add it as trusted. Then look at your own servers: all of them must be upgraded to a release with risk detection. Together, these are the requirements for setting up email alerts.